A planner whose firm hasn't connected its private-fund platforms runs a brief for a new client, and every read comes back without positions. He wants to know what he can usefully do next. The `/alts-brief` skill in Anthropic's Claude for Financial Advisors plugin tells Claude to offer only follow-up directions that the run can actually deliver. A fund-level look counts only for positions a platform returned, and a sleeve whose reads came back empty or `NOT CONNECTED` is not presented as waiting to be shown. Where no read returned positions at all, the chat's close is shorter rather than padded. It offers the manual fallback in place of the directions: upload a statement or export, or paste position details. The usual floor of two directions applies only to a run that produced something.